# Worked example: a first smart reports delegate in Claude Enterprise

Nadia is an Owner of a Claude Enterprise organization with smart reports turned on. Tomás leads two sales teams and wants to see how they use Claude. He is on the **Custom roles** access level and is not an admin.

Nadia opens **Analytics > Smart reports** (claude.ai/analytics/insights) and clicks "Manage access." On the **Who can run reports** screen she types Tomás's email under **Add people** and picks him. His row appears under **People with access**.

In the **Can run reports on** column she sets his scope, which is the part of the organization he may report on. Her identity provider doesn't send department or cost center attributes through SCIM, so those two kinds aren't offered. She selects the groups "Sales East" and "Sales West," which come from **Organization settings > Groups**. The maximum is 50 values of each kind per person.

Because Tomás is the first delegate saved, smart reports creates a group called **Smart Reports delegates** and a custom role with the same name, assigned to the group and holding the **Smart Reports delegated admin** permission. Tomás is placed in the group, which gives him permission to run reports. Nadia leaves the role alone, since manual edits aren't recommended.

Tomás receives no notification, so Nadia messages him. He clicks his name in the lower left corner in Claude and goes to **Analytics > Smart reports**. His list is titled **Your reports**. After he clicks "New report," the **People in scope** menu shows only Sales East and Sales West, both selected. He narrows the selection to Sales East and runs the report.